Before the first query to Masnet in a conversation, one skill of the Masnet plugin for Chilean public procurement is meant to be used, as its description in the Claude marketplace states. It contains the shared rules for working with Masnet from the assistant and the connection's initial steps, and it is named masnet-primeros-pasos.